**The same session fails every night**

A farm-equipment dealer's nightly job copies transcripts of Claude sessions run on staff computers into an internal wiki. One ID has failed for a week, and the job requeues it each time.

The Compliance API is returning the 404 `Local session not found.` for it. The check is to compare the ID with the list of local sessions, meaning sessions that run on users' machines:

```text
GET /v1/compliance/apps/sessions/local
```

If the session has dropped out of the list, either its content aged past retention or it is no longer in an organization the key can read. In both cases the transcript is not retrievable, and the job should take the ID out of its queue.

A different 404, `Local sessions are not available.`, returned on every call including the list, calls for keeping the queued IDs.